Exit code 1, paired with the message a developer gets once a sign-in is over, is what an unattended job receives when it tries to start Claude Code after its account's organization sign-in has ended. This affects scheduled jobs and CI jobs that rely on a developer's sign-in to an organization managed in the Enterprise Admin Console. Advance warning is available in the job's own output, which displays the date the sign-in ends if the job uses Claude Code 2.1.347 or later.